**I assumed "chat tags" only covered ordinary conversations on claude.ai. Are coding sessions left out?**

No, they are included. Chat and session tags apply to three kinds of work outside claude.ai projects: chats, Claude Code sessions, and Cowork sessions. In a Usage and Cost Analytics API report that includes these tags, the location of the work decides which value it counts toward. Usage outside a project counts toward the value on its chat or session, and usage inside a project counts toward the project's value. A Claude Code session outside any project with `cost_code` set to `CC-4410` therefore adds to `CC-4410`. These reports are in beta for eligible Claude Enterprise organizations.